**When the second model also declines**

A refusal can still reach an app after the Claude Messages API has tried a second model. The requested model declines first, the API forwards the same request to the fallback model, and that model may refuse as well. What comes back in that case is the most recent refusal. Code that uses server-side fallback, the beta feature behind this flow, therefore still needs to handle a refused response.